**We run the same Claude Enterprise MCP tunnel from two installs. One is on the new connect token and the other is scheduled for tomorrow. Can the Owner revoke the old token today?**

Hold off until tomorrow's switch is finished. Revocation has to wait until no install of the tunnel stack uses the old token, because an install disconnects when its token is revoked. Revoking today would disconnect your second install.

Leave the old token active, switch the remaining install, and confirm it's connected. On Helm, that means no old pod remains and every new pod is Ready. On Docker Compose, the new tunnel client logs `relay authenticated`. Only then ask the Owner to revoke. A leaked token is a different case: respond to the leaked credential instead of following this replacement routine.